**An `SDKUserMessage` generator for between-turn changes in TypeScript**

An async generator of `SDKUserMessage` objects, passed to `query()` as `prompt`, lets a TypeScript Claude Agent SDK program reconfigure between turns. The generator holds the second message behind a promise. After the first `result` message, the loop awaits `setModel()` and `setPermissionMode()` and then resolves the promise. `message.message.model` on assistant messages identifies the model. On the Claude API, the output names `claude-sonnet-5` first and `claude-opus-5` second.

```typescript
import { query, type SDKUserMessage } from "@anthropic-ai/claude-agent-sdk";

function userMessage(text: string): SDKUserMessage {
  return { type: "user", message: { role: "user", content: text }, parent_tool_use_id: null };
}

let startSecondTurn!: () => void;
const secondTurnReady = new Promise<void>((resolve) => {
  startSecondTurn = resolve;
});

async function* turnPrompts(): AsyncGenerator<SDKUserMessage, void> {
  yield userMessage("Reply with exactly: ready");
  await secondTurnReady;
  yield userMessage("Reply with exactly: done");
}

const session = query({
  prompt: turnPrompts(),
  options: {
    model: "claude-sonnet-5",
  },
});

let turnModel = "";
let completedTurns = 0;

for await (const message of session) {
  if (message.type === "assistant") {
    turnModel = message.message.model;
  } else if (message.type === "result") {
    completedTurns += 1;
    if (completedTurns === 1) {
      console.log(`First turn model: ${turnModel}`);
      await session.setModel("claude-opus-5");
      await session.setPermissionMode("acceptEdits");
      startSecondTurn();
    } else {
      console.log(`Second turn model: ${turnModel}`);
      break;
    }
  }
}
```